Knowing which companies are on a website, and how closely they match the site owner's ideal customer, is what Leadfeeder offers its users. The Claude marketplace listing for the service's plugin puts it this way: "Leadfeeder shows you which companies are on your site and how well they fit your ideal customer." The plugin brings that view of visiting companies into Claude.